**Telling a live session from a dead one behind a gateway**

A TypeScript Agent SDK host that routes traffic through a gateway at `ANTHROPIC_BASE_URL` may see the gateway keep a response open with keep-alive pings. Ending the session for silence is the wrong reaction while Claude Code's stream watchdog (its abort check for stalled response bodies) is still waiting. The liveness signal to read is the `ping` stream event, delivered when `includePartialMessages` is set. Claude Code releases earlier than v2.1.257 stopped sending those frames 5 minutes after the last real stream event.